Conversation history in Claude means what staff asked and what Claude answered. For an organization adopting Claude on a Team or Enterprise plan, it is the new kind of data to think about. Most of what staff give Claude, such as the spreadsheets, documents and notes they already handle every day, is covered by rules the organization has today.